The head of application security at a software company hears that code scanning may have been switched off for one of the company's organizations, and wants to confirm it without asking every admin. The Compliance API answers this through the `claude_code_security_center_config_updated` activity, returned by `GET /v1/compliance/activities`. An entry of this type appears when Claude Code Security Center scanning is enabled or disabled for an organization. The boolean `enabled` reports the state after the change: `true` means Security Center is now on, and `false` means it is now off. The optional `environment_id` identifies the environment used for security scanning and may be missing or null. The entry's `actor` field shows who or what made the change.

```
GET /v1/compliance/activities?activity_types[]=claude_code_security_center_config_updated
```